Ingrid maintains a web service on a remote machine and connects to it from Claude Desktop over SSH. Partway through, she notices that her session is in the wrong directory, and she would like to switch without starting over. Since the week of December 14–18, 2026, Claude Desktop can move an SSH session or a WSL (Windows Subsystem for Linux) session to another folder. One condition applies: the session must have no worktree. Ingrid's session has none, so she has two ways to make the move. She can use Change folder…, or she can use the command:

```
/cd
```

Her teammate, who runs a WSL session on Windows, has the same two options under the same condition.